A matter marked heightened or clean-team in the commercial-legal plugin (anthropics/claude-for-legal) carries three written answers. The first is the reason for that confidentiality level. The second is who is allowed to see the matter's files. The third is whether reading across matter folders is acceptable for this matter even when cross-matter context has been turned on globally. The matter-workspace skill's `matter.md` template collects these answers under the heading "Notes on confidentiality".